**We review the same competitor every quarter. Do I need to give Claude Cowork the files and instructions again each time?**

No. Create a project from your working folder, which is the folder on your machine that you gave Claude access to in the Claude desktop app. The project keeps the sources and the instructions attached. For a competitive comparison, those sources are files such as the competitor's pricing page PDF, their datasheet, your positioning doc and last quarter's comparison deck. If you track a company called Acme each quarter, for example, you would turn your Competitive / Acme folder into a project and return to it for the next round.